Once a tool class is written, a single builder call makes it part of a request to the Claude API. In the Anthropic Java SDK that call lives among the beta types, so the request parameters are imported from `com.anthropic.models.beta.messages`, the request is sent through `client.beta().messages()`, and the reply arrives as a `BetaMessage`. The call itself is `MessageCreateParams.Builder.addTool(Class<T>)`, which receives the class literal.

```java
import com.anthropic.models.beta.messages.*;
import com.anthropic.models.messages.Model;

static class GetWeather {
    public String location;
}

// client is an AnthropicClient
BetaMessage response = client.beta().messages().create(
    MessageCreateParams.builder()
        .model(Model.CLAUDE_OPUS_5_6)
        .maxTokens(2048)
        .addTool(GetWeather.class)
        .addUserMessage("What's the temperature in Dallas, TX?")
        .build());
```